A bakery owner reads that he kept two percentage points less of each sale last month and can't tell whether to worry. That kind of drop is margin compression, a shrinking gross margin. According to the P&L (profit-and-loss) narrative example in the month-end-prep skill of Anthropic's Small Business plugin, it should be explained in concrete dollars, not just percentages.

The sample narrative, for a candle maker in March 2024, reports gross margin dipping to 60% from 62% in February. It then names the cause: beeswax from a new supplier running about 8% higher than the previous one. It estimates the effect at current volume as "roughly USD 200/month" and calls that "not alarming, but worth a conversation with them or a price comparison before next order." A recap for the baker written this way would give the cause, the monthly dollar amount and a next step.